**Review comments: "Speed up the Claude agent loop"**

This pull request makes four changes to an agent built on the Claude API, all meant to cut latency. Each needs revision.

**Lowering `max_tokens` to shorten replies.** Please restore the higher value. This parameter should serve only as a safety stop. It does get suggested as an output limit for reducing latency, but even then it belongs in the backstop role and should not be tuned for speed.

**Ending the loop silently at twelve calls.** A cap on calls per task is acceptable as a blunt guard against a loop that never ends, but as written the task dies without an answer. Add a last-call message: one turn before the cap, tell the model that it has a single call left, so that it answers. Send the warning as a new message, or use the in-message form and add it to the end of each tool result in that turn. This follows the placement used for an elapsed-time clock. Check the target model's migration guidance first, since some models treat harness text inside or straight after a tool result as a possible prompt injection.

**Shrinking the task budget halfway through.** The task budget is the token allowance the model sees counting down across the loop. Changing it mid-task invalidates the prompt cache, so pick one value at the start.

**Leaving the SDK client unexamined.** The target is 60 seconds, yet nobody has compared the client's timeout and retry settings with it. Please do that, and confirm we have rate-limit headroom, so that 429 retries do not end up as our slowest cases.